**Finance wants one number: what cache hit percentage should I forecast for prompt caching on Claude batch jobs?**

Give them a range. With prompt caching in the Message Batches API, users typically see cache hit rates from 30 percent to 98 percent, and where a workload lands depends on its traffic patterns. A cache hit is a request that reuses content already stored in the cache.

The spread is wide because the Message Batches API provides cache hits on a best-effort basis: its requests are processed asynchronously and concurrently. A forecast that assumes every request hits the cache would overstate the savings, so model the cost at both 30 percent and 98 percent.